**`/deploy-checklist` with a monitoring connector**

`/deploy-checklist` is a skill in the Engineering plugin of Anthropic's knowledge-work-plugins repository, and it gives Claude two added tasks when a monitoring tool (placeholder `~~monitoring`) is connected. One is to pre-fill the rollback trigger thresholds, the limits at which a deploy would be reversed, from current baselines. The other is to set up a post-deploy metric watch. Both apply only when that connector is available.